`doctor` is the diagnostic command of the tunnel client in a Claude Enterprise MCP tunnel install. Run it when the client never connects, then fix the check that fails. On Helm, the command is:

```bash
kubectl -n mcp-tunnel exec <pod> -c tunnel-client -- \
  /tunnel-client doctor --config /etc/tunnel-client/config/tunnel-client-config.yaml
```

Replace `<pod>` with a pod that isn't Ready. If that pod's status is something other than `Running`, treat the problem as a rollout that doesn't finish.